An impatient co-founder of a 3D-printing troubleshooting bot wants `effort` lowered today, since thinking tokens dominate the Claude API bill. The project has no scored test set yet.

A cost-optimization pass run through `/claude-api cost-optimize` does not apply that change. Effort belongs to the tradeoff levers, along with budgets, model choice and multi-model architectures, and each of them changes what the model can do. A tradeoff lever that still needs an eval stays a proposal. The same holds for any lever, free win or tradeoff, whose measurement runs the user did not approve.

The proposal carries two pieces of information: the expected savings and the published quality cost. The co-founder can then see both what lower `effort` might save and what Anthropic's published runs show it giving up. In the report, the diff is tagged *needs an eval*.